A text-adventure game starts with a top-level `system` prompt that has Claude narrate in long, ornate paragraphs. When combat begins the studio wants terse lines, and after combat it wants medium-length ones. The developer worries that three contradictory instructions leave the outcome undefined.

The Claude Messages API defines the order. A mid-conversation system message, meaning a `role: "system"` entry inside `messages`, takes precedence over the top-level `system` field for the turns that follow it. Among system messages, a later one outranks an earlier one when they conflict. On a supporting model such as `claude-opus-5-6`, the game appends this after the player's turn:

```json
{ "role": "system", "content": "Combat has started. Narrate in one or two short sentences." }
```

When the fight ends, a newer system message asking for medium-length narration wins over both the combat rule and the original prompt.